A museum's events assistant finds the screen content stored in Zoom has become a jumble. He wants one folder per exhibition, and a way to edit or remove those folders as exhibitions change.

Digital signage content folders in the Zoom Rooms Content API serve this purpose. The Zoom plugin for Claude, published in `anthropics/knowledge-work-plugins`, lists four operations in its Rooms endpoint inventory:

```
POST   /rooms/content/digital_signage/folders              Addadigitalsignagecontentfolder
GET    /rooms/content/digital_signage/folders/{folderId}   Getdigitalsignagecontentfolderdetails
PATCH  /rooms/content/digital_signage/folders/{folderId}   Updateadigitalsignagecontentfolder
DELETE /rooms/content/digital_signage/folders/{folderId}   Deleteadigitalsignagecontentfolder
```

The museum's developer creates each exhibition folder with `POST`. After that, the folder is addressed by its `{folderId}`: `GET` reads it, `PATCH` updates it and `DELETE` removes it when the exhibition ends. The base URL is `https://api.zoom.us/v2`, and the exact scopes are listed on the Zoom API Hub page for each operation.